`ownedSession()` is a function in `src/lib/client.ts` of the road trip planner quickstart in anthropics/claude-quickstarts. It decides whether a Claude Managed Agents session ID belongs to the app, and it accepts an ID only when three conditions hold: the ID resolves, the session was created on the quickstart's planner agent, and the session is still live. Every route runs this check. The ID arrives in a cookie sent by the browser and becomes an API path parameter, while the server's Anthropic credentials can see every session in the workspace.